To read about URL validation and request signature verification in the webhooks skill of the Zoom plugin, open `verification.md`. The Zoom plugin is a partner-built Claude plugin for planning, building and debugging Zoom integrations, kept under `partner-built/zoom-plugin/` in the GitHub repository anthropics/knowledge-work-plugins. A second file in the skill's `references` folder has a name that suggests the same topic, but it holds no guidance of its own and simply links to `verification.md`. That redirecting file is `signature-verification.md`.